**Getting a fresh answer about which tools are offered**

In Claude Code, a loop keeps each answer from the `tool.offer` event until a mod prompts a new ask by calling `$.ui.invalidate("tool.offer")`. The new ask runs the sec-default mod's hook exactly as the original one did, with the policy read through the memo. Two conditions cause that hook to send all tools past the user tier, out of reach of the plugins a person installed: a failure in the hook before it has handed the tool on, and the absence of any policy to read.